A developer at a catering company keeps pasting the rate sheet and menus into her agent's prompt, and the prompt grows every time the kitchen adds a document. She would prefer that the agent open them as ordinary files.

Sessions in Claude Managed Agents (beta) accept mounted files. She uploads each one with `client.beta.files.upload`, then adds an entry with its `file_id` and a `mount_path`, the location where the agent finds it, to a `resources` list. In the Anthropic Python SDK:

```python
import os

resources = []

def mount(path, content):
    f = client.beta.files.upload(file=(os.path.basename(path), content.encode(), "text/plain"))
    resources.append({"type": "file", "file_id": f.id, "mount_path": path})

mount("/mnt/user-data/pricing_rules.md", "# Pricing Rules\n...")
```

After uploading, she passes `resources=resources` to `client.beta.sessions.create` with `betas=["managed-agents-2026-04-01"]`. Her system prompt can then simply name the path, as in "Pricing rules are in /mnt/user-data/pricing_rules.md."